**Does a bigger y from Claude mean higher up the image?**

*I'm new to image work and only know graphs from math class. Claude gave one label y = 80 and another y = 900, so I sorted the 900 one as the heading. The reading order came out backwards.*

The label at y = 80 is the one nearer the top. Claude's coordinates use the standard image convention: `(0, 0)` sits at the top-left corner, x grows as you move right, and y grows as you move down. That vertical direction is the reverse of a classroom graph.

To order detected regions from top to bottom, sort by ascending y. In an `[x1, y1, x2, y2]` box requested as top-left and bottom-right corners, `y1` marks the upper edge and `y2` the lower edge.